A build engineer wants a script to list the tools of an MCP server that needs two startup options of its own. He copies his working browser command, adds `--cli`, and the server no longer gets its options.

The MCP Inspector's CLI client reads the `--` separator in the opposite direction from the web and TUI clients. For the CLI, everything before `--` is the target (the server command and its arguments), and everything after it is the Inspector's own options:

```bash
mcp-inspector --cli node build/index.js --config /etc/myserver.conf --verbose -- --method tools/list
```

With no `--`, the CLI takes as its target only the leading run of arguments that don't start with a dash, which here is `node build/index.js`. Any server that takes flags therefore needs the separator. The web and TUI clients instead pass what follows `--` to the server.